Amazon Bedrock, Vertex AI, and the Claude API all gained the same new Anthropic model on June 20, 2024. Developers on any of these three platforms could use it from that date, and Anthropic presented it as the most intelligent model it had released up to that point. The model in this three-platform launch was Claude Sonnet 3.5.